**Subscribing to one user's video in the Zoom Video SDK**

To have a user's raw frames sent to a delegate, an application makes a subscription call that names a resolution. The Zoom plugin's Linux Video SDK guide, in Anthropic's knowledge-work-plugins repository, uses `ZoomVideoSDKResolution_720P` together with a new `VideoRenderer`, its sample delegate that handles incoming frames.

```cpp
pipe->subscribe(ZoomVideoSDKResolution_720P, new VideoRenderer());
```

Here `pipe` has the type `IZoomVideoSDKRawDataPipe*`. It is obtained beforehand from an `IZoomVideoSDKUser`, which the example takes from a callback, by calling `user->GetVideoPipe()`.